**SDK reference: reading the EFS status field in each language**

After a platform on Claude Platform removes a customer's eligibility mark, it retrieves the customer's user profile to see whether Enterprise Frontier Safeguards (EFS) has ended. One field reports this, and its spelling and empty value depend on the language.

| Language | Field | Empty value |
|---|---|---|
| Python | `programs.efs` | `None` |
| Rust | `programs.efs` | `None` |
| Ruby | `programs.efs` | `nil` |
| Java | `programs.efs` | `Optional.empty()` |
| C# | `Programs.Efs` | `null` |
| Go | `Programs.Efs` | `null` |
| Otherwise | `programs.efs` | `null` |

**What comes before the check.** The customer's traffic has already left EFS, and the mark has been removed, either by switching off **EFS eligible** on the profile in the Claude Console or by an API call. That call is identical to the request for removing the zero data retention (ZDR) mark. A customer who will be served with ZDR keeps the mark, so this removal doesn't happen for them.

**How to read the result.**

- *Empty.* This is the usual outcome, and it normally arrives within seconds.
- *Still set after 10 minutes.* Some EFS features might remain in effect. Contact your Anthropic account team.
- *Kept or regained for a customer whose own application Anthropic approved.* Removing the platform's mark leaves that separate approval standing, so the field can hold a value. For this customer, moving the traffic is the action that ends EFS through the platform.